A management consultant is drafting a slide on the gap between automating one chore and reworking how a whole company operates, and he wants an executive's short statement of the larger goal. Jessica Zoob, Chief Executive Officer of Morgan Stanley Fund Services (MSFS), gave one in Anthropic's article dated December 18, 2026. Speaking of the business's work with Claude, she said: "Our ambition is to agentify the business, not just automate individual tasks." MSFS provides back-office operations for hedge funds, and at that date it was embedding agents powered by Claude Opus 5.5 across daily reconciliations, monthly net asset value (NAV) processes, investor servicing, financial reporting, and tax. His slide should present the quotation as Zoob's stated ambition.